An IT administrator at a logistics company is fielding requests from engineers who want to hand coding tasks to Claude and have them continue after their laptops are shut. The company is an Enterprise customer, and she needs to know which employees qualify. A contractor on a personal subscription has asked the same thing.

The feature in question is Claude Code cloud sessions, which run on Anthropic-managed cloud infrastructure. Access depends on the plan and, for Enterprise, on the seat type. Cloud sessions are available on the Pro, Max, and Team plans. Enterprise users get them if they hold premium seats or Chat + Claude Code seats. She should check each engineer's seat for one of those two types, and the contractor qualifies if his subscription is Pro or Max.